The owner of a make-to-order shop is going on leave and must arrange who signs off at each stage of a quote while she is away. She needs the exact pause points. For Chain 1 of the Claude for Manufacturing plugin, `approval-gates.md` lists four gates, each tied to a step number. The questions come at step 4, the bid/no-bid decision at step 5, the design at step 8, and release at step 11. The design gate is Gate 3, where the estimator confirms the part model before any hour is derived. The file tells skills that when someone asks where sign-off is needed, they list every gate with its step in this way and never answer with a bare count like "there are four gates." The chain stops at each one and says where it stopped.